**Troubleshooting: common confusions about the MCP Scientific Computing Interest Group**

**"I took it for a working group."**
Its group type is Interest Group (IG). It is a Model Context Protocol (MCP) community group that explores use cases for MCP in scientific and engineering workflows.

**"I can't find how to get in."**
Anyone may take part. The entry point is the #scientific-computing-ig channel on the MCP Contributors Discord.

**"I can't find the meeting schedule."**
The frequency and the duration of the group's Working Session are both marked TBD, meaning still to be determined. The purpose is set: the sessions are for sharing use cases and for technical discussion.

**"My question about tokens for a scientific MCP server seems to be in the wrong place."**
Authorization and identity mechanics are out of scope for the Scientific Computing IG. OAuth flows, scopes and token handling belong to the MCP Authorization IG. A person asking which OAuth scopes a simulation server should require is asking an authorization question and should raise it with that group.

**"I don't know who facilitates the group."**
The initial charter named Cory Kinney as Facilitator for the initial term. The GitHub handle is @corykinney.

**"I need the date the group was chartered."**
The initial charter was recorded on 2026-08-24.